**From repeated failed fetches to a direct statement in Cowork**

Retries followed by reports of failed fetches were what Cowork users used to get when their organization lacked access to fetching web content. As of 2026-09-02, Claude told the user about the unavailability instead of making those attempts. The condition for the new behavior was that web fetch was not available for the organization, and the release that made the change was Claude Desktop v1.44121.1.